A moving company's estimate chat, built on the Messages API with Claude Sonnet 5.5, has one helper function that pushes operator settings onto `messages` as `role: "system"` entries. New conversations succeed when the helper only sets how hard Claude should work, and they fail when it adds the company's house rules.

The difference is content. A `system` message carrying `text`, `tool_addition` or `tool_removal` blocks cannot be the first entry in `messages`. (The latter two change which tools are available and are in beta.) A message with empty content that only sets the effort level is allowed to come first. Rules that apply from the very start belong in the top-level `system` field:

```json
{
  "system": "Quote by room count. Ask about stairs.",
  "messages": [{"role": "user", "content": "I'm moving a two-bedroom flat."}]
}
```